# Matching a task to You.com's Claude-based capabilities

You.com, a platform for research and workflow automation, uses Claude in several ways. This guide follows Anthropic's customer story on the company and separates what was offered from what was planned or predicted.

**If the task is a deep report,** You.com uses Claude to generate in-depth research reports by analyzing multiple sources. Its Research Agent relies on Claude for comprehensive, contextually relevant information. CTO Bryan McCann called the agent's results high-quality and comprehensive, and said they spared him many searches and much scrolling through ads and attention-grabbing content.

**If the task involves code or charts,** Claude provides coding assistance on You.com and analyzes data visualizations.

**If the task is a complex business process,** You.com uses Claude to automate workflows for enterprise customers.

**If the task is specific to one user,** You.com offers customizable AI agents that the user can configure for it.

**If the goal is to share an agent,** that work was just beginning when the story was written. You.com planned to focus on customization and multi-agent systems. McCann said the company was starting to make the platform "multiplayer," so that people could configure, create and share custom agents with whichever model they chose.

**If the goal is to launch a business or product,** the story offers McCann's prediction, not a feature. He compared using AI to having access to designers, engineers, PMs and CFOs, and expected time to execution to drop for many things. More equal access to knowledge and experience, he said, would let more people move from an idea to a business or product much faster.